Each time the owner of a small coffee roastery asks Claude for a wholesale email, he pastes in the same notes about tone, product naming, and sign-off. None of the ready-made options he has seen know his brand.

A custom skill suits him. In the Claude apps, custom skills are skills you create yourself for specialized workflows, such as generating emails, applying brand guidelines, and integrating with your issue tracker. A skill is a directory whose `SKILL.md` file defines when it should be activated and what instructions Claude should follow.

The description deserves care, since Claude sees each skill's name and one-line description first and reads the instructions when a request matches. Once the skill is on, he describes the email he wants, or types `/` in the message box and selects it. **Code execution and file creation** must be on for skills to run.